Halfway through a bug hunt, a mobile developer notices that Claude can't reach the crash-report tools that his company provides. His habit is to quit the app, reopen it and hope.

In Claude Desktop on 3P, version 20.24353.0 or later, he can ask Claude in the Code session instead. Claude can check which of the organization's managed MCP servers, the ones that an administrator lists in `managedMcpServers`, are working. It can reconnect a server that failed, and it can turn a server on or off for the user. A message such as "Check whether the crash-report server works and reconnect it if it failed" covers his case.

Turning a server on or off comes with a confirmation: Claude asks the user first, unless the session is in **Auto mode** or bypass permissions mode.